A laundromat-app developer puts the API key in a config file, schedules the access-record check, and it quits immediately with status `2`. For `axt-verify`, Anthropic's open-source verifier for the Access Transparency transparency log (beta), that status signals a usage or configuration error. The key is read only from an environment variable, never a flag or file:

```bash
export ANTHROPIC_COMPLIANCE_ACCESS_KEY="<your Compliance Access Key>"
axt-verify --org 25f6429a-3293-49bf-afed-cb312911554b \
  --state /var/lib/axt-verify/25f6429a-3293-49bf-afed-cb312911554b.state \
  run
```

An unset `ANTHROPIC_COMPLIANCE_ACCESS_KEY` is one of four causes. The others are a missing or malformed flag, a key the API rejects with `401` or `403` before any checkpoint has verified, and a state file that cannot be read or that belongs to another origin, the fixed string identifying an organization's log.